**Q: The Claude API's endpoint for adding an OIDC issuer lists only `sandbox_egress_restricted` as an error. So if I handle that one 403, I've covered every failure, right?**

That would leave gaps. `sandbox_egress_restricted` (HTTP 403) is the only error code specific to Create Federation Issuer, `POST /v1/organizations/federation_issuers`, but the endpoint can also return the Claude API's general HTTP errors, as any method can.

Handle both kinds. Look for `sandbox_egress_restricted` in `error.details.error_code` of the response body, and keep a general path for other error statuses. One more case applies to this endpoint: the issuer's `name` must be unique within the organization, and sending a duplicate name returns 409.